All outbound traffic from a car-wash chain's scheduling assistant passes through an in-house proxy that forwards only approved headers. A developer asks for a new one to be approved so that old booking lookups get cleared from long chats, and the proxy's owner wants to know what it is for.

It is a beta header. On Claude Platform, beta headers give access to experimental features and new model capabilities before they become part of the standard API.

The feature in this case is context editing, which selectively clears content such as old tool results from conversation history and is in beta on every model. Its required beta header is `context-management-2025-06-27`. Once the proxy lets that value through, the assistant sends it along with the `context_management` field on its `/v1/messages` requests.